`prev_page` doesn't appear at all in responses from Claude Managed Agents (beta) list endpoints that lack backward pagination, which currently covers every endpoint except `GET /v1/sessions`. Those endpoints drop the field; they don't send it as `null`. Parsing code therefore needs to allow for the key being missing. In Python, with `body` holding the decoded JSON response as a dict:

```python
previous_cursor = body.get("prev_page")  # None when the field is absent or null
```

Indexing with `body["prev_page"]` would fail on, for example, a list of vaults.